"How well-represented was this in what it read?" is the question that Claude Academy's AI Capabilities and Limitations course recommends for deciding whether to rely on an AI model's knowledge. It replaces the yes-or-no question "does the AI know this?" The phrase "what it read" refers to the model's training data, so the question directs attention to how much of a presence the topic had in that data.